"A Level 2 asset doing Level 4 work" is Anthropic's label for a single skill that became how a whole function handles a recurring problem. The skill carries a team's product marketing (PMM) context from task to task and is usable by any team member. It is paired in Claude Cowork with the company homepage and with internal tools linked through MCP, giving access to Slack threads and Glean searches. The result is an HTML mockup shared after 15 minutes, according to Joe Stych, Zapier's Head of Product Marketing, quoted in "Deploying Claude across your organization."